**I've worked with FHIR for years and I'm curious: what does clinical-note-extract do with hypothetical findings on export?**

It gives two choices: leave them out, or use a `RiskAssessment` resource. The clinical-note-extract skill in Anthropic's anthropics/healthcare repository classifies each finding's `temporality` as current, historical or hypothetical. The first two map to `Condition.clinicalStatus`, as `active` and `inactive` respectively. According to the skill, `temporality: hypothetical` has no native FHIR field, and its mapping entry reads "no native field — omit, or use a `RiskAssessment` resource".